The Claude Haiku 4.5 system card is a document published by Anthropic about that model. It covers two subjects: the safety evaluations of Claude Haiku 4.5 and the deployment decisions made for it. The card is hosted on Anthropic's website at https://www.anthropic.com/claude-haiku-4-5-system-card and is one of the reference materials for this legacy Haiku model.